**Q: Will PR Steward check with me before it changes my branch? And how can I tell it's active on a PR?**

It won't ask. While PR Steward watches a GitHub pull request, it pushes commits and replies to comments without asking first, so expect new commits on the branch that you didn't write. The sign that it's active is a label: a watched pull request carries `claude-pr-steward-watching`. If you'd rather it not act on that pull request, remove the label or comment `@claude stop`. PR Steward is the agent that works on failing checks, merge conflicts, and review feedback, and it's in public beta on Claude Team and Enterprise plans.